**What can a Contributor do on a shared Claude artifact?**

*Someone gave me Contributor access to an artifact. Is that just another word for editor?*

No, it's more limited. Contributor is a sharing level for Claude artifacts that lets you use the artifact, save what you enter in it, and comment. It doesn't let you edit the artifact itself. With a shared checklist, for example, you could save your entries and leave a comment, but you couldn't rework the checklist artifact.

On Enterprise plans, Contributor is also a ceiling. A user whose custom role lacks the Artifacts capability gets Contributor access at most, even when the artifact was shared with them as an Editor.